**Q: I only want to add a second host to my Claude Tag Bundle credential. The secret is already stored, so surely I don't need to send it again?**

You do need to send it. On the Claude API's beta Update Bundle Credential endpoint, the request must include the secret in two cases: when the update lets the credential match requests that it did not match before, and when it changes a setting in `auth`. Adding a host to `allowed_hosts` falls under the first case. For a `basic` credential, the body looks like this:

```json
{
  "allowed_hosts": ["api.example.com", "reports.example.com"],
  "auth": {
    "type": "basic",
    "username": "svc-billing",
    "password": "your-password"
  }
}
```

Changing only `display_name` meets neither condition.